# Removing a service account from a workspace in the Claude API

The beta organization API of the Claude API includes an endpoint named Remove Workspace From Service Account. It ends a membership, meaning the link between one service account and one workspace:

```
DELETE /v1/organizations/service_accounts/{service_account_id}/workspaces/{workspace_id}
```

The path begins with the service account and then names the workspace. A second route, `DELETE /workspaces/{workspace_id}/service_accounts/{service_account_id}`, starts from the workspace instead. The first route mirrors the second, so the same removal can be addressed from either side of the link.

## Idempotent removal

An operation is idempotent when repeating it leaves things as the first call left them. This endpoint works that way. If the membership has already been removed, another DELETE still returns 200.

## The default workspace

Membership in the default workspace comes in two forms, and the endpoint treats them differently.

- **Implicit membership.** A DELETE against a service account's implicit default-workspace membership returns 200, but it is a no-op. The membership persists after the call.
- **Explicit membership.** When an explicit membership row exists for the default workspace, deleting that row reverts the service account to the implicit `workspace_user` membership.

In neither case does the service account leave the default workspace. A 200 from this endpoint can therefore mean four things: a membership was removed, it was already gone, an implicit default-workspace membership was left untouched, or an explicit default-workspace row gave way to the implicit `workspace_user` membership.